**Checking that every acquisition is tracked in TRES Finance**

Confirming that no acquisition is missing, that internal transfers pair up correctly, and that non-taxable inflows are followed all require looking at acquisitions at the sub-transaction level. TRES Finance offers an 11-column, single-tab (raw_data) export for this, with Is Taxable and Is Internal Transfer columns next to TX Hash, Sub TX Index, Acquisition Date, Quantity, Unit Cost and Total Cost. It shows how each acquisition adds to the cost basis stack. The tres-report-advisor skill for Claude Code catalogs it under Cost Basis Reports as Cost Basis Inventory, API type `COST_BASIS_INVENTORY`.